**Q: If a user enters an API key through MCP's URL mode elicitation, who sees it? And can my server leave it to the client to establish who the user is?**

The MCP client doesn't see it, and your server can't hand off the identity check. URL mode elicitation sends the user to a URL in the browser, and Model Context Protocol proposal SEP-1036 (created 2025-07-22, status Final) defines three trust boundaries for it. First, the MCP client never sees sensitive data that the MCP server obtains via URL elicitation. Second, the MCP server must independently verify the user's identity. Third, third-party services interact directly with users through secure browser contexts. SEP-1036 captures the design as it was accepted, so consult the current MCP specification for authoritative wording.